**Q: I asked Claude Code to add a remote to my repo and got `could not lock config file .git/config`. Why can it edit my code but not do this?**

Adding a remote writes to `.git/config`, and Claude Code's Bash sandboxing treats that file as a protected path. With sandboxing on, Claude's shell commands can fail when they write to such a path. The error isn't limited to remotes: Git commands that write to this file, such as `git config` and `git remote add`, hit the same block.

Open a terminal outside Claude Code and run the Git command there yourself. That terminal isn't under the sandbox, so the protection on `.git/config` doesn't apply to it.